**What is the Epilepsy Foundation's technology chief ultimately hoping AI will do for the organization?**

David-Alexandre Jost, Chief Technology and Innovations Officer of the Epilepsy Foundation, described his goal in a Q&A with Anthropic about how the nonprofit uses Claude. He wants an organization where "AI helps us do more of the work that matters." He paired that with a second aim: that the Foundation stays confident that what it puts in front of its community, people with epilepsy across the United States, is valuable and accurate. Jost presented this as what he wants for the Foundation, so it is a stated aspiration and not a measured result.